A Slack session can still exist after the organization's inactivity period has passed. Early access sessions, older routines' runs, and coding sessions Claude launched from a direct message on a member's own account are examples that may outlast it. Two cases are outside the rule entirely: the earlier Claude in Slack, and one-to-one direct message sessions begun while the member's Claude account was connected through a personal plan or a different organization. These limits apply to the Enterprise plan's **Retention period for Claude Tag sessions** setting.